An MCP server checks the audience and scope of tokens that Keycloak issues to agents of a self-hosted Claude Managed Agents deployment. On the Keycloak side, the server's URL is entered in **Included Custom Audience** of an **Audience** mapper, and **Include in token scope** is turned on. Both settings live on a client scope named after the server's scope. There is one per scope, each attached as optional to the deployment's client.